**Total beginner question: what is a "tool confirmation" in Claude Managed Agents, and when would my app ever have to send one?**

It's the event your client sends to answer a tool call that stopped to wait for your decision. The agent wanted to use a tool, the call paused, and your confirmation says allow or deny.

A call pauses like this in two cases. One is `always_ask`. The other is `auto` with no determination, which people tend to overlook, so don't drop the confirmation code just because nothing is set to `always_ask`.

In the Anthropic Java SDK, a paused call arrives on the session's event stream as a tool-use event whose `evaluatedPermission()` holds `BetaManagedAgentsAgentEvaluatedPermission.ASK`. You respond with a `BetaManagedAgentsUserToolConfirmationEventParams` event, sent through `client.beta().sessions().events().send(...)`.